**Why content on a Claude span can be missing or shortened**

An OpenTelemetry span from the Claude API or the Anthropic SDK may show less content than expected for three reasons. A span without Full content carries none of the attributes tagged Content. Material that Anthropic's safeguards withheld from a response is also kept off the API's spans. Finally, oversized content is cut down to the content limits by both the SDK and the API, and the flag that signals this is `anthropic.content.truncated` with the value `true`.